**Q: Is Claude mainly pitched as something you ask questions of, like a search box?**

A: Anthropic's Claude product overview page (claude.com/product/overview) pitches it as more than that. Under the heading "Give Claude more," the page says: "Hand Claude a task, not just a question." It names three kinds of work to bring: routines, tangled ideas and big projects. The illustrative examples on the page follow that framing. Their prompts mostly ask for finished work, such as "Roll the H2 budget with the new headcount plan" or a request to pull a week of customer feedback and group it into themes, and the demos, labeled "Opus High," show Claude opening files and producing the result.